A corporate strategy manager keeps a watchlist that includes GitHub, YouTube and DeepMind, and none of them shows a funding round in her weekly recap. She is unsure whether that means a quiet week. According to the S&P Global funding-digest skill in the anthropics/financial-services repository, the empty result has a different cause. DeepMind, GitHub, Instagram, WhatsApp, YouTube, BeReal and similar companies are subsidiaries, and they have zero independent funding rounds. The skill tells Claude to note them as "acquired/subsidiary" in context and not to report them as "no activity." Such companies can be spotted ahead of time: `get_info_from_identifiers` returns a `status` field, and the value `"Operating Subsidiary"` means the company exists but is owned by a parent.